**Q: Does TestChimp MCP rerun the whole test suite for every change?**

It has a feature for running less than that. TestChimp MCP, the Claude marketplace listing for the TestChimp QA platform, runs Smart-Smoke, which executes only the tests relevant to a given change. In the listing's words, it "runs Smart-Smoke to execute only the tests relevant to a change." Tests unrelated to that change are left out of a Smart-Smoke run. Smart-Smoke covers the running stage of the workflow that TestChimp describes for coding agents, alongside planning tests as Markdown in your repo and writing or fixing Playwright tests where coverage is missing.